A blank screen lasting up to five seconds used to appear when someone attached to a stopped background session in Claude Code's research-preview agent view. On Windows, background work in flight did not yet carry over when a session was moved to the background. One release addressed both and also made a supervisor (the manager of background session processes) that couldn't accept connections exit and release its lock by itself. That release was Claude Code v2.1.195.